Ireland's Higher Education Authority, acting through the National Forum for the Enhancement of Teaching and Learning, gave partial support to a course on teaching and assessing AI fluency. The 2025 copyright is held by Rick Dakan, Joseph Feller, and Anthropic, and the license that applies is CC BY-NC-SA 4.0. These terms belong to Claude Academy's course Teaching AI Fluency.